`cleanupStream(stream)` is the cleanup function in the Diagnostic Page Pattern example for the Zoom Probe SDK, part of the Zoom plugin's probe-sdk skill. It makes two calls on `prober`, the example's `Prober` instance: `releaseMediaStream(stream)` first and `cleanup()` afterwards. The example's notes state the related rule: "Always release media streams when diagnostics are complete."

```javascript
export function cleanupStream(stream) {
  prober.releaseMediaStream(stream);
  prober.cleanup();
}
```